**Claude's morning brief in Slack quit showing up and told me it's paused. Did I break something?**

You reached a usage limit. In Claude Tag, a Slack member who hasn't connected a Claude account gets DMs and daily briefs billed to the organization only until one of three limits is hit: 7 days, $50 of usage (or the organization's **Default spend limit** when that is lower), or 50 sessions. The scheduled morning brief and end-of-day wrap fall inside those same limits. When you reach one, the briefs pause and you get this message:

"Your daily briefs are paused. Connect your Claude account to keep them going."

Connecting your Claude account is the way to continue them.